An online furniture shop generates product blurbs with Claude Opus 4.5, and its developer has written a regular expression to cut introductory sentences off the front of each reply. She would prefer to decide the opening words herself.

The Claude Messages API calls this a prefill: text that the developer writes in an `assistant` message and places last in `messages`. Claude picks up where that text stops. A prefill sets how a response starts, for instance in a fixed format or with no preamble.

```python
messages = [
    {"role": "user", "content": "Write a blurb for an oak desk."},
    {"role": "assistant", "content": "Description:"},
]
```

Position is what defines it, so an `assistant` message earlier in the list is not a prefill. Claude 4.5 and earlier models accept one unless retired on the platform in use. All other models return a 400 error.